**Q: New here. What can Claude actually do inside each of the three Google apps?**

Claude for Google Workspace (in beta for Pro, Max, Ultra, Team, and Enterprise plans) edits the open file from a sidebar, and the work differs by app.

- **Google Docs:** it drafts, rewrites, shortens, and restructures long documents, such as cutting a 14-page brief to 6.
- **Google Sheets:** it builds spreadsheet models, explains, writes, and fixes formulas, cleans up data, and adds charts. You could ask why a VLOOKUP returns #N/A for some rows and have Claude fix it.
- **Google Slides:** it creates new slides, splits a crowded slide into two, tightens wording, and restyles a deck, for example with the fonts and colors from the title slide.